**Q: I created a HubSpot note through the API and forgot to tie it to the customer's contact. I assume I can still connect them without recreating the note. Is that true?**

Yes. According to the HubSpot CRM API reference in the `hubspot` plugin of `anthropics/claude-tag-plugins`, an engagement (call, email, meeting, note or task) links to a contact, company or deal in one of two ways: the `associations` array in the create request, or the v4 associations API afterward. The second route covers your case:

```
PUT /crm/v4/objects/notes/{fromId}/associations/contacts/{toId}
[{"associationCategory": "HUBSPOT_DEFINED", "associationTypeId": 202}]
```

The built-in type ID for note → contact is 202. When in doubt, look IDs up live with `GET /crm/v4/associations/{from}/{to}/labels`, because a stale or misremembered ID silently links the wrong records.